**Clicked Save, but retention isn't on**

Saving alone doesn't enable 30-day retention for a Claude Console workspace. A confirmation dialog follows **Save**, and its terms must be accepted first. To verify, reload the Data retention page (`platform.claude.com/data-controls/retention`) with the workspace chosen in the dropdown and check the selection. Once it is set, the workspace's requests to Covered Models (those requiring 30-day retention, such as Claude Fable 5.2) succeed. Protected health information must stay out of that workspace if the Business Associate Agreement covers it only with zero data retention. The option is **Standard data retention**, labeled **Anthropic managed** in some organizations, such as those approved for Enterprise Frontier Safeguards.